A catering company's ordering bot fills in supplier web forms. Claude asked for three steps in one turn: open a page, click a field and type a quantity. The click failed, yet the developer's loop typed the quantity anyway.

The Claude API's browser use tool (`browser_toolset_20260801`) has a set procedure for applications that execute the calls themselves. When a call fails, return a `tool_result` for it with `is_error: true` and a description of the failure, then stop executing. Each later call in that turn still gets its own `tool_result`, with `is_error: true` and this exact text:

```
Not executed: an earlier action in this turn failed.
```

Here `navigate` gets its normal result, `left_click` gets the error description, and `type` gets the fixed text. All three results echo `"toolset_name": "browser"`, and none can be omitted, since an unanswered call gets the next request rejected.